A web developer has an afternoon of mechanical edits ahead, updating the same import line across many files. Nothing about it needs deliberation, and he'd rather not pay for the model to ponder each change.

In Claude Code, many of a session's output tokens are thinking tokens. The effort level, set with `/effort`, controls how much thinking the model does per turn, and the chosen level persists as the default for the next session.

For a session known in advance to be grunt work, Lydia Hallie's August 14, 2026 article gives a step below `/effort low`. Launch Claude Code like this:

```
MAX_THINKING_TOKENS=0 claude
```

That turns thinking off for that one session only. The exception is Fable 5, where this setting does not turn thinking off.